**Scrolling and moving vertically in a Claude Code mod's pane or band**

When a Claude Code mod draws more rows than its pane or band can display, the user scrolls with Page Up, Page Down, Home, End, or the Up and Down arrows, provided the pane or band has keyboard focus. With content that fits, the two arrows step from control to control instead. A terminal text field is handled separately: in an `Input`, the arrows travel through the field's own rows, then leave its first row for the previous control or its last row for the next one.